The saved text of a sensitive plugin option is never shown when you list a plugin's configuration from the shell in Claude Code. To read the saved values of the non-sensitive options, pass `--json` to `claude plugin configure` (v2.1.285 or later). Leaving all flags off hides every value and shows only labels per option: `required` or `optional`, `sensitive` where the plugin's manifest says so, and `set` or `not set`.

```bash
claude plugin configure formatter@my-marketplace --json
```